Personal connectors, meaning a member's own claude.ai connectors, are a separate path into channels where Claude Tag (Claude working in Slack) is active. Once a member allows it, their connectors serve that member's own requests in a channel, and each one, Slack included, reaches whatever the member's account can. No organization setting turns them off in channels entirely. A connector blocked under Organization settings › Connectors does stay blocked in channels. Companies that handle protected health information (PHI) must count every unblocked connector among the tools that stay PHI-free.